Hannah is building an internal form where team leads at her publishing company pick a permission level for their automation accounts. The form currently has a free-text box, and people type things like "admin" or "dev".

A dropdown suits the job better, because the `workspace_role` body parameter of the Claude API's Update Service Account Workspace Member endpoint has a fixed set of four values:

- `"workspace_admin"`
- `"workspace_developer"`
- `"workspace_restricted_developer"`
- `"workspace_user"`

The parameter's type is named `NoBillingWorkspaceRole`. Hannah fills the dropdown with these exact strings and sends the chosen one as `workspace_role` in a `POST` to `/v1/organizations/workspaces/{workspace_id}/service_accounts/{service_account_id}`. The selected value replaces whatever role the service account held in that workspace. Her backend makes the call with an `org:admin` OAuth access token, as Admin API keys are not accepted.